Since a tool can return text formatted like a `[Text from file ...]` entry, a Claude Enterprise reviewer needs a way to confirm what was really sent to a connector by file. Start with an untruncated entry. The Compliance API cuts remote session entries at 10,000 bytes unless you pass `tool_result_max_bytes=-1`, and for chat messages the default is 10,000 characters, controlled by `tool_result_max_chars`. Drop the entry's first line and encode the remainder as UTF-8. Its SHA-256 hash should match the one in the `sha256:<hash>:<path>` reference within the `tool_use` block's `input`.